**Briefing: three tips from the signature-request skill**

**Subject.** The signature-request skill belongs to the Legal Productivity Plugin, published in Anthropic's GitHub repository anthropics/knowledge-work-plugins. Its job is to get a document ready for e-signature and route it: the skill runs a pre-signature checklist, sets up the signing order, and sends the document for execution. Its instructions end with three tips, two concerning checks on the parties and signers and one concerning the period after signing.

**Entity names.** The first tip is to check entity names carefully. The skill gives its reason in one sentence: "The most common signing error is incorrect legal entity names." This ranking is the skill's own claim, and no figures accompany it. The same concern appears in the pre-signature checklist, where one item asks for correct legal entity names on the signature blocks.

**Authority.** The second tip is to verify authority, which means making sure that each signer is authorized to bind their organization. The wording covers every signer and makes no distinction between the parties.

**Filing.** The third tip is to keep a copy. Executed copies, meaning the signed versions, should be filed immediately after execution in cloud storage or a CLM (contract lifecycle management system). The skill writes these destinations as the placeholders `~~cloud storage` and `~~CLM`, and refers readers to CONNECTORS.md for unfamiliar placeholders.

**Limit.** The plugin's README states that it assists with legal workflows but does not provide legal advice, and that licensed attorneys should review AI-generated analysis before it is relied upon for legal decisions.